**Reviewing and deleting organization plugins (Anthropic TypeScript SDK, beta)**

Cleaning up an organization's plugins involves two requests. A GET on /v1/organizations/plugins shows which plugins exist, typed in the Anthropic TypeScript SDK as `BetaPluginsPageCursor`. A DELETE on /v1/organizations/plugins/{plugin_id} removes a specific one, and its result is typed as `BetaDeletedPlugin` rather than `BetaPlugin`. On the beta resource `client.beta.organization.plugins`, the first request is `list` and the second is `delete`.

```ts
const plugins = await client.beta.organization.plugins.list({ ...params });
const deleted = await client.beta.organization.plugins.delete(pluginID, { ...params });
```